**A Grid-wide Slack channel that a Claude Tag lookup doesn't find**

When a channel is shared with an entire Slack Enterprise Grid, searching under one workspace's ID can return an empty list, because the record might sit under the Grid's ID. Empty means only "not set up under these IDs". A match returns a single item, while `404` signals a workspace that you don't own or a Grid workspace lacking setup. These results apply to List Slack Channels and List Slack Workspaces with all their Slack ID parameters supplied, in the beta Claude Tag API for Claude Enterprise organizations.